**Why an appendix value disappeared from the agent's context**

An agent that summarizes its own history tends to retain the facts central to its task and lose individual table cells. A Claude Cookbook test from March 20, 2026 showed the split: the summary still named killifish as a match for the shortest-lived vertebrate probe and scored 3 of 3 on high-level facts, but it scored 0 of 3 on specifics drawn from appendix tables, including a 0.72 ratio in Table A7. This loss of exact detail is the cost of compaction, the `compact_20260112` context edit in the Claude API (beta `compact-2026-01-12`).